Two developers compare notes. Farid, whose Claude Code connects straight to the Claude API, got an oversized-request error that spelled out how much of it was images. Lucia, whose company routes traffic through a gateway, got only this:

```text
Request too large (max 32MB). Accumulated images and attachments in the conversation pushed the request over the limit. Run /compact, or double press esc to go back and remove attachments.
```

The route explains it. When the request went directly to the Claude API and the API itself rejected it, Claude Code measures the conversation and words the message according to whether recovery can work. Through a proxy, gateway, or cloud provider, the general message is what appears. Lucia can follow its advice: run `/compact`, or press Esc twice to go back and remove attachments.